**Which endpoint, key and scope do I need for the conversation inside a Claude cloud session? We're on Claude Enterprise.**

Use the Compliance API's remote session messages endpoint, `GET /v1/compliance/apps/sessions/remote/{session_id}/messages`. Remote sessions include those that run in the cloud in Anthropic-managed environments, and the endpoint supports eDiscovery exports and data loss prevention enforcement. It is open only to Claude Enterprise organizations, and coverage of some products is in beta. Authenticate with a Compliance Access Key that holds the `read:compliance_user_data` scope. An Admin API key (`sk-ant-admin01-...`) won't work and gets 403 Forbidden.

```bash
curl --fail-with-body -sS \
  "https://api.anthropic.com/v1/compliance/apps/sessions/remote/cse_01WpQrStUvXyZaBcDeFgHjK6/messages" \
  -H "x-api-key: $ANTHROPIC_COMPLIANCE_ACCESS_KEY" \
  -H "anthropic-version: 2026-10-21"
```

Replace the `cse_` ID in the path with the session you want.